**Work locally in a Claude Code project**

**Work locally** is an item in the **+** menu of the project conversation in Claude Code Projects (public beta). In the Claude desktop app, the option is called **Work in a local folder**. Choose it and write what you want done to ask for the task's thread to run on your computer. Saying in your message that the task should run on your computer works too. Connect the folder through Remote Control first, which needs Claude Code v2.1.302 or later on that machine.